**How do I prove my Bash guard really stops commands when it breaks? I'd rather find out now than later.**

Break it on purpose. In the Claude Agent SDK, take the `PreToolUse` hook (the callback that runs before a tool call) on your `Bash` matcher, with `onFailure: "block"` set in TypeScript or `on_failure="block"` in Python. Make the callback raise an error, then ask Claude to run a Bash command. The tool result should include this text:

```
failed; blocking because onFailure is "block"
```

Don't look for your own exception message in what Claude says, because Claude doesn't see the callback's error text. The option requires TypeScript Agent SDK v0.3.317 or later, or Python Agent SDK v0.2.177 or later.